A product analyst at a tutoring company wants a chart with two bars for every homework answer: effort spent reasoning and effort spent on everything else. The Claude Messages API response gives him a total output count, and he needs to split it.

The `usage` object in the response supports this split. `output_tokens` is the inclusive total used for billing. `thinking_tokens`, inside `output_tokens_details`, counts the output tokens generated as internal reasoning, and it is always less than or equal to `output_tokens`. Subtracting one from the other approximates the non-reasoning output, and the result is never negative.

This Python works on the parsed JSON response and skips cases where the breakdown is null:

```python
usage = response["usage"]
details = usage.get("output_tokens_details")
if details is not None:
    non_reasoning = usage["output_tokens"] - details["thinking_tokens"]
```

He labels the second bar as approximate, because the subtraction is an estimate.